Whether a person has memory in Claude depends first on the plan. On a Team or Enterprise plan, availability is decided by the owners. On a Free, Pro, Max or Ultra plan, nothing has to be switched on, because memory starts enabled by default in Claude on the web, in Claude Desktop and in Claude Mobile.